**Closing off every outcome except one tool**

Three tools are defined in a Messages API request, `get_order_info`, `create_invoice` and `send_email`, but this step must send an email. Claude Opus 5 can be restricted so that the other two tools and a plain reply are all disallowed. The same restriction gets a 400 error from Claude Opus 5.6 and 5.5, Sonnet 5.6 and 5.5, Fable 5.2 and 5.1, and Mythos 5.2 and 5.1, and it errors with manual extended thinking (`thinking: {type: "enabled"}`) on other models. It is expressed through the `tool` type: `tool_choice` set to `{"type": "tool", "name": "send_email"}`.